A mobile developer keeps Claude Code sessions running on a laptop and on a desktop build machine. Looking at a list of whimsical session names, she cannot tell which computer each one belongs to, so she has been keeping a sticky note.

Claude Code 2.1.92, dated April 4, 2026, changed how Remote Control sessions are named. The machine's hostname became the default prefix, so a computer called `myhost` produces a name such as `myhost-graceful-unicorn`. With that, the name itself tells her where a session runs.

If a hostname means little to her, perhaps because it is an asset number, she can override the prefix with the `--remote-control-session-name-prefix` flag and supply a label of her own choosing.